**Code review: a script that sets the served version of a Plugin**

A Claude Enterprise team submitted this call to the Update Plugin endpoint of the Claude Plugins API, wrapped in a loop that resends it immediately after any failure:

```bash
curl https://api.anthropic.com/v1/organizations/plugins/$PLUGIN_ID \
    -H 'Content-Type: application/json' \
    -H 'anthropic-version: 2026-10-21' \
    -H "Authorization: Bearer $ANTHROPIC_API_KEY" \
    -d '{"served_version_id": "latest"}'
```

**Body value.** `served_version_id` does not accept `latest`. It needs a version ID with the `pluginver_` prefix, just as `$PLUGIN_ID` must hold an ID prefixed `plugin_`. The corrected call:

```bash
curl https://api.anthropic.com/v1/organizations/plugins/$PLUGIN_ID \
    -H 'Content-Type: application/json' \
    -H 'anthropic-version: 2026-10-21' \
    -H "Authorization: Bearer $ANTHROPIC_API_KEY" \
    -d '{"served_version_id": "pluginver_01KaZmQpRsTuVwXyZ2b4c6d8"}'
```

**Retry loop.** Resending on every failure is too broad. With content scanning enabled for the organization, two scan-related failures call for a retry. A 409 with `error_code` `scan_pending` means the version's `content_scan.status` is `processing`, and the retry belongs after the scan finishes. A 503 is returned when the scan outcome cannot be read at that moment, and it is retryable.

**Request volume.** The limit is 60 requests per minute for the whole organization, and every Plugins API request that creates, changes or deletes something draws on it. A tight loop competes with the organization's other write calls, so add a delay.

**Side effect.** Add a comment stating that a successful run pins the served version and that the pin cannot currently be undone.